A recruiter at a design agency has a post that feels stiff and unlike her company. She wonders what to type to get it fixed, and whether the same tool could also write the company's style rules.

In Tribe AI's Brand Voice plugin for Claude Cowork, the brand-voice-enforcement skill covers the first need. It is meant for content requests such as "write an email", "draft a proposal", "create a pitch deck", "write a LinkedIn post" or "write a Slack message". It also triggers on phrases like "on-brand", "write in our voice", "make this sound like us" and "this doesn't sound on-brand", so either of the last two fits her post.

Her second need belongs elsewhere. The skill is not for generating guidelines from scratch, which is the work of the guideline-generation skill, and it is not for discovering brand materials, which is handled by discover-brand.